**Q: Our OpenTelemetry dashboard filters on `service.name` equal to `claude-code`. Data from Claude Desktop's Code sessions in WSL and on SSH hosts vanished in December. Did telemetry break?**

More likely it is arriving under a different name. Claude Desktop v18.19841.1 (2026-12-01) changed the OpenTelemetry `service.name` for Code from `claude-code` to `claude-code-desktop` when no service name is set. Having no service name set is often the case on SSH hosts and in WSL, which fits the gap that you see.

Update your dashboards, alerts and filters so that they match both values:

```
claude-code
claude-code-desktop
```